Three ingredients go into an HTTP call that retrieves an organization's security control results from Claude Platform. The credential is a Compliance Access Key, passed as `x-api-key: $ANTHROPIC_COMPLIANCE_ACCESS_KEY` in the cURL example. The version header in that example is `anthropic-version: 2026-10-21`. The address combines the host `https://api.anthropic.com` with a path containing the organization's ID. Sent with `GET`, they form a Compliance API Security posture request:

```
GET https://api.anthropic.com/v1/compliance/organizations/{organization_id}/security_posture
x-api-key: $ANTHROPIC_COMPLIANCE_ACCESS_KEY
anthropic-version: 2026-10-21
```